**A photo with a caption needs one judgment**

Users often upload an image with some text attached, and a moderator may have to weigh the two together. For an application with that requirement, the relevant feature is Claude's multimodal capability, which covers analyzing and interpreting text as well as images. Such a need points toward using Claude rather than a rules-based or traditional machine learning approach.